**My state machine for Claude Managed Agents has branches for `completed` and `failed` sessions, and neither ever fires. What values does `status` take?**

Neither of those values exists. A session, meaning a running instance of an agent inside an environment, always reports one of four statuses:

- `idle`: the agent is awaiting input or is paused at its budget cap, and `stop_reason` explains why.
- `running`: the agent is actively working.
- `rescheduling`: the session is being (re)scheduled after a retryable error.
- `terminated`: the session has ended irreversibly.

Both completion and an unrecoverable error lead to `terminated`, so that status alone does not mean failure. Fetch the session to tell the two cases apart. Errors arrive as `session.error` events in the event stream and have no status value of their own.